**How to get a shareable digest from reg-feed-watcher**

The reg-feed-watcher skill, part of the regulatory-legal plugin in Anthropic's claude-for-legal repository, reports new regulatory items in a digest. These steps cover getting that digest as a file.

1. **Decide whether you want a file.** The digest appears in the chat by default. A shareable Markdown file is also written whenever at least one item ranks above the FYI tier. To turn the file off, set `Digest output → chat only` explicitly in `~/.claude/plugins/config/claude-for-legal/regulatory-legal/CLAUDE.md`.

2. **Choose the location.** Set `Digest output path` in the same CLAUDE.md. If it is unset, the file goes to `~/regulatory-legal-digests/reg-digest-YYYY-MM-DD.md`.

3. **Run as often as needed.** A second run on the same day doesn't overwrite the first. When today's file already exists, the skill appends a section under a timestamped subheader, since a morning digest and an ad-hoc check can fall on one date. The file matches the chat output in content and format, with the work-product header, source tags and verify-citations footer included.

4. **Share or convert.** The skill reports the path after writing. Share the Markdown as it is, or make a .docx with Pandoc:

```
pandoc <path> -o <path>.docx
```

5. **Watch for a failed write.** If permissions, disk, or a missing directory you didn't authorize creating blocks the write, the skill falls back to chat-only output and tells you so.

6. **Verify before anyone acts.** The footer warns that the regulatory citations are AI-generated, unchecked against a primary source, and sometimes fabricated, misquoted or stale. Confirm accuracy, effective date and current status against Westlaw, your firm's research platform or the issuing authority's website. Begin with items whose source tag says `verify`, such as `[web search — verify]`, because those carry higher fabrication risk.